**Q: Claude on Google Cloud is one product, right? So PDF handling should be identical however we get it there.**

There are two offerings, and their PDF support differs. Claude Models on Google Cloud (Anthropic managed) handles PDFs through both the Messages API and Managed Agents, for all models, the same availability that the Claude API has. Claude Models on Google Cloud (Google managed) handles PDFs through the Messages API, also for all models, but with base64 sources only: the document block's `source` has `"type": "base64"` and carries the encoded file in `data`. Find out which of the two you have before writing code. A design that depends on Managed Agents reading PDFs fits the Anthropic managed offering, while a base64 Messages API request works on either.